On-call runbooks at a smart-thermostat company are written as terminal commands, while its provisioning code is Python. A developer updating the runbook needs to know where the terminal tool keeps machine identities, trusted token signers and access rules.

The `ant` CLI has one command group for each Workload Identity Federation (WIF) resource in Claude Platform's Admin API, and each group matches a Python SDK accessor:

| Resource | `ant` CLI | Python SDK |
| --- | --- | --- |
| Service accounts | `ant organization:service-accounts` | `client.organization.service_accounts` |
| Federation issuers | `ant organization:federation:issuers` | `client.organization.federation.issuers` |
| Federation rules | `ant organization:federation:rules` | `client.organization.federation.rules` |

The CLI separates levels with colons and spells `service-accounts` with a hyphen, where Python uses dots and an underscore. Both send the `org:admin` access token from `ANTHROPIC_AUTH_TOKEN`, or perform the federation exchange themselves in an automated workload.